**Q: I want eight companies plotted over time. Am I correct that the competitive-analysis skill won't put all eight series on one chart?**

A: Correct. The chart rules of the `competitive-analysis` skill in Anthropic's anthropics/financial-services repository say that more than 6 series should be split across multiple charts or shown in a table. Legends have rules too. A legend stays inside the chart boundary and does not float over the plot area. It goes on the right side for pie charts with up to 6 slices, and at the bottom for line or bar charts with up to 4 series. Pie charts display their percentages on the slices themselves, not just in the legend.